**What to send first, and where to look afterward**

Hana builds a crossword-hint app. Her company's new Cloud Storage bucket has just been selected for the workspace, and she wants proof that something lands in it. The bucket is customer-owned storage for Enterprise Frontier Safeguards (EFS, in beta), which keeps a workspace's Sealed Safety Data in your own cloud account.

She sends test requests containing no sensitive data to that workspace. On Claude Platform, they need a credential for that workspace. Next she lists `slab/`, filling in the `bucket_name` and `organization_id` from her apply command:

```bash
gcloud storage ls gs://<bucket_name>/<organization_id>/safeguards-data/slab/
```

Any objects listed show that Sealed Safety Data arrives. Hana can't conclude from them that Transcripts or Safety Cases arrive, because `slab/` doesn't show either one.